**When Claude makes an easier version of a worksheet for struggling students, how does it keep it from feeling like the "remedial" sheet?**

The `k12-lesson-differentiation` skill, published in Anthropic's `anthropics/k12-teacher-skills` GitHub repository, has a rule for this called "asset framing." The skill adapts an existing lesson into below, at and above proficiency versions, and its output contract applies asset framing to the below-tier student documents. The rule has two parts. Language that students read must not signal reduced expectations. Scaffolds, meaning supports such as an organizer, an annotation frame or a sentence support, must appear as natural task design rather than as announced supports. The help is still printed on the page, but nothing there presents it as extra help.